Before her consulting team adopts a new research aid, Priya asks one question: what information stands behind its answers about young, privately held companies?

For the CB Insights plugin, the listing in the Claude marketplace gives an inventory. It says the plugin draws on 11M+ double-validated company profiles and on coverage of recent equity deals, which the listing calls "leading." It also names proprietary taxonomies, unique scores and hidden signals, along with over 20 years of technology research. The stated purpose of this material is to help users identify and analyze relevant, high-potential companies.

Priya can report these items to her team as the listing's own claims, including the profile count of 11M+, the word "double-validated" and the research history of more than 20 years. The page to cite is claude.com/marketplace/plugins/cb-insights.